To point at a specific input from inside a prompt, a QuickDesign CLI user writes a label based on the input's position. The second image passed with `--reference-image <url|path>` is `@Image2`, and the first clip passed with `--reference-video <url|path>` is `@Video1`; both flags can be repeated. `--reference-audio <url|path>` can be repeated too, but at most 3 times, giving `@Audio1` through `@Audio3`. The QuickDesign skill (quickdesign plugin, anthropics/claude-plugins-community) describes this as the reference grammar of Seedance 2.0 Reference-to-Video.